**Worked Example: Finding UX Issues in a Phone Simulator**

Priya is on a Max plan and runs the Claude Desktop app on a Mac with macOS 15. She has built a mobile app and wants Claude Cowork to look for UX problems in it. No connector exists for her phone simulator, which makes this a job for computer use: the beta feature (Pro, Max, and Ultra plans; macOS and Windows) through which Claude clicks, types, and opens apps the way a person would. She has enabled it, and no further setup is required.

Before starting, she looks at what is open. Claude navigates by taking screenshots, so it can see anything visible on the screen or in the apps she permits, including personal data, sensitive documents, or private information belonging to her or to others. Files and apps with sensitive information should be closed first. The check matters because no sandbox stands between Claude and her applications.

She writes: "Open the phone simulator, go through my app's sign-up screens, and list the UX issues you find." She approves the permission prompt for the simulator.

Because she is on macOS 15, Claude works in background windows by default. Priya keeps using her Mac, since Claude leaves her pointer and keyboard alone and generally waits while she types. If the task needs the full screen, Claude asks her permission the first time in the session before taking over.

Computer use suits other local work too, such as navigating an internal dashboard that lacks a connector, or compiling local files and connected tools into a formatted competitive analysis.